Changing an existing memory store in Claude Managed Agents (beta) is done with a `POST` request to `/v1/memory_stores/{memory_store_id}`, the operation named UpdateMemoryStore. A memory store is the persistent memory that agents keep across sessions. Looking up the store's details takes a `GET` on the same URL (GetMemoryStore), and removing the store takes a `DELETE` there (DeleteMemoryStore).